**Huge logs are eating my context**

*My log-fetching tool returns a wall of text, and honestly I only care about the error lines. Can Claude trim that down before reading it?*

Yes, through programmatic tool calling. In this Claude API feature, Claude calls your tool from code in a code execution container (version `code_execution_20260120` or later) and can process the data before it reaches the model's context window. Claude might write this Python:

```python
server_id = "srv-01"
log_text = await fetch_logs({"server_id": server_id})
errors = [line for line in log_text.splitlines() if "ERROR" in line]
print(f"Found {len(errors)} errors")
for error in errors[-10:]:  # Only return last 10 errors
    print(error)
```

The code keeps only lines containing "ERROR", then prints their count and the final 10 of them instead of the whole log.